**Briefing: Nuvemshop Sales & CRO Skills - Automations.app**

Nuvemshop Sales & CRO Skills - Automations.app is a plugin listed in the Claude marketplace, at claude.com/marketplace/plugins/nuvemshop-sales-cro-skills-automations-app. According to its marketplace listing, the plugin contains 10 skills, all in English and all intended for Nuvemshop, an e-commerce platform. The abbreviation CRO in the plugin's name stands for conversion rate optimization.

The listing names ten subject areas for the skills, in this order:

1. Product variants
2. Mobile checkout
3. Pix
4. Installments
5. Brazilian shipping by CEP
6. Coupon profitability
7. Popup opt-ins
8. Cart recovery
9. Shopping feeds
10. GA4

Three of these entries use short names. Pix is a Brazilian instant payment method, CEP is the Brazilian postal code, and GA4 is Google Analytics 4. The Pix and CEP entries tie part of the plugin's subject matter to Brazil, while the language of the skills themselves is English.

Beyond the ten areas, the listing mentions one further item, which it words as "Optional Poptin guidance." Poptin guidance is therefore described as an optional part of the plugin and is stated separately from the list of topics that the 10 skills cover.